**GKE 1.37.2-gke.1325000 removes Agent Sandbox `v1alpha1`**

Google Kubernetes Engine (GKE) 1.37.2-gke.1325000 and later versions remove the Agent Sandbox add-on's `v1alpha1` API. Without the move to `v1beta1`, no self-hosted Claude Managed Agents sandbox starts, and a sandbox is the pod where a session's shell and file tools run. If the cluster or any sandbox chart install still shows `v1alpha1` at this version, follow the cluster recovery procedure. Don't start with the move.